An HR director describes a résumé screening tool by saying it "uses user data" and that mistakes "could cause harm". Her counsel cannot assess anything from descriptions that loose.

The default AI impact assessment template of the aia-generation skill (ai-governance-legal plugin, repository anthropics/claude-for-legal) asks for specifics in two sections. Section 2, Affected parties, records who the system acts on (employees, customers or third parties), the scale, and any vulnerable groups. Its "Harm if wrong" entry must be the most realistic worst case, specific and not generic.

Section 3, Data inputs, requires specific fields rather than "user data". It also records whether personal data is used and whose, whether data leaves the perimeter and to which vendor, and how the model was trained: company data used, foundation model, or fine-tuned on a named dataset. The default applies when no house format was captured.